**Quick tour of what Enterprise analytics contains**

*I'm brand new to the Claude Enterprise Analytics API and have to explain it in a meeting tomorrow. What are the big buckets?*

There are four:

1. **User activity:** daily metrics for each user across Claude products.
2. **Activity summaries:** organization-level daily, weekly, and monthly active users, along with seat counts and pending invites.
3. **Project, skill, and connector usage:** adoption breakdowns, covering both classic projects and the new projects experience.
4. **Cost and usage reports:** token usage and cost over time.

The fourth bucket depends on your plan. It applies to usage-based Enterprise plans, and on seat-based plans it reflects usage credits only. Its endpoints are also legacy, though still supported; new integrations should use the Usage and Cost Analytics API.